Two jobs often come together when an organization adopts Claude: guarding sensitive data in prompts, responses, and files, and keeping a record of activity for eDiscovery, supervision, and compliance. Proofpoint handles both through its Claude Compliance API integration. For protection it applies data loss prevention (DLP), AI-aware classifiers, and Insider Threat signals, and for recordkeeping it captures and retains Claude activity, in line with the controls already covering the organization's other technology. Conversation content is exposed by the Compliance API on Claude Enterprise and not on Claude Platform.